To display the text of a comment that Claude flagged in a batch moderation request, an application works from the comment's position in the batch. The JSON format requested from Claude refers to each flagged message by that position, so the wording comes from the application's own `user_comments` list. Anthropic's Python example loops over the parsed response, `response_obj`, like so:

```python
for violation in response_obj["violations"]:
    print(f"""Comment: {user_comments[violation["id"]]}
Explanation: {violation["explanation"]}
""")
```

The field that links a reported violation to its message is `id`.